**Before you run the cleanup script: four questions about deleting Files API files**

A script that tidies a workspace in the Claude Files API comes down to one Python line per file:

```python
client.files.delete(file_id)
```

It sends `DELETE /v1/files/{file_id}`. Answer these questions before the first run.

**Who else might be using the file?** A file belongs to the workspace where it was uploaded, and any request in that workspace can reference it. Another service sharing the workspace may depend on a file that your script considers stale. The same shared access is why the IDs fed to the script, or to any other request, must never come from untrusted sources.

**Can a wrong deletion be undone?** It cannot, because deleted files are not recoverable. Access through the API ends shortly after the call, though the file may persist in active Messages API calls and their associated tool uses. From there, user-deleted files are deleted in accordance with Anthropic's data retention policy.

**Is there a point in deleting a file that has already expired?** Its content is already unretrievable and released from the storage quota, but its metadata stays visible for up to 30 days. Deleting removes that metadata at once. Expiration is not a guaranteed-deletion control, as content may be retained for a limited period for safety review before permanent deletion. For a file that should go before its `expires_at`, the same delete call applies.

**Will the run leave a record?** With a Developer API key, a CLI sign-in or the Claude Console, each deletion appears in the Compliance API's Activity Feed as `platform_file_deleted`, alongside `platform_file_uploaded` for `POST /v1/files` and `platform_file_content_downloaded` for `GET /v1/files/{file_id}/content`. Entries are written only while the Compliance API is on.